To locate wasted Meta and TikTok ad spend and get budgets pacing better, a user of the Adspirer Social Ads plugin for Claude has a dedicated skill. It is meant for recommendations on optimizing paid social and for making user-approved changes. Among the plugin's six skills, this one is `adspirer-social-ads-optimization`.